**ENOENT and `${APPDATA}` in a server's logs**

On Windows, a Model Context Protocol (MCP) server configured in Claude Desktop can fail to load with an ENOENT error, leaving a log error that mentions `${APPDATA}` inside a path. The possible fix is to write out the expanded value of `%APPDATA%` in the server's configuration. It goes in the `env` key, beside `command` and `args`, in that server's entry in `claude_desktop_config.json`:

```json
"env": {
  "APPDATA": "C:\\Users\\username\\AppData\\Roaming"
}
```

Substitute your own username, and then start Claude Desktop once more.